A platform engineer named Leila maintains an MCP server for her team. Alongside it she keeps a wiki page of standard prompts that teammates copy and paste into Claude Code, and they often lose track of the page.

MCP prompts fit this case. MCP servers can expose prompts, and those prompts appear as commands in Claude Code. If Leila exposes her standard prompts from the server, teammates who use it can invoke them as commands instead of pasting text.

On their side, teammates use `/mcp` to set up the servers a project needs. Typing `/` shows the commands available to them, and typing letters after the slash filters the list. As with any Claude Code command, it is recognized only at the start of a message.